Description is the first section of the pull request template in the GitHub repository anthropics/claude-cookbooks. Its instructions are two HTML comments. The first reads "Provide a clear and detailed description of your changes." The second applies to cookbook contributions and adds two things for the contributor to explain: what the cookbook demonstrates, and why it is valuable. The template is kept at `.github/pull_request_template.md`.